**Q: I review our MDM profile on every Claude Desktop release. Anything to change for v20.10192.1 or v20.3155.2?**

Nothing in either one. Claude Desktop v20.10192.1 (2026-12-29) and v20.3155.2 (2026-12-28) made no managed configuration changes.

The similar version numbers are easy to confuse with releases that did change the configuration. Claude Desktop v20.10192.0, also dated 2026-12-29, added seven keys, among them `deniedModels` and `managedProjects`. Claude Desktop v20.3155.1 (2026-12-24) added three: `skipApprovalsEnabled`, `artifactsDeviceAccessEnabled` and `artifactsEmbeddedVideosEnabled`. If your profile already accounts for those two releases, v20.10192.1 and v20.3155.2 give you nothing more to review.